Whenever a test run fails in Kwame's project, he types the same reminder to Claude: the dependencies probably need installing. He would like that hint delivered without him.

A Claude Code `PostToolUseFailure` hook can do it. The hook runs when a tool that started executing fails, and it may return `additionalContext`, a string that is added to Claude's context alongside the error. The field goes inside `hookSpecificOutput`, together with the event name:

```json
{
  "hookSpecificOutput": {
    "hookEventName": "PostToolUseFailure",
    "additionalContext": "Additional information about the failure for Claude"
  }
}
```

Kwame's script inspects the failed call, and when it is the test command, replaces the placeholder string with his advice about dependencies. `additionalContext` is the event-specific field for `PostToolUseFailure`; the JSON output fields available to all hooks can be returned as well.